**`docker rm -f "$NEW"`: what it removes and what to run before it**

`docker rm -f "$NEW"` deletes the second tunnel client container after a failed connect token switch on a Docker Compose install of a Claude Enterprise MCP tunnel. Read that container's log first, because it shows the cause of the failure.

```bash
docker logs "$NEW"
docker rm -f "$NEW"
```

`$NEW` was set earlier in the switch, right after the second client was started to read the new token. Both commands need that variable, so use the shell session in which the switch ran.